Permission boundaries in Workload Identity Federation (WIF), the Claude Platform mechanism that exchanges an identity provider's JWT for a short-lived Anthropic access token, come from two settings. One is the `oauth_scope` on the federation rule. The other is the `organization_role` of the service account that the rule targets. The token's effective permissions are the intersection of the two. The scope is a hard upper limit, so a broader role never lifts the minted token above it.